A sales trainer has heard that her company switched on presentation making in Claude Desktop, which it runs through Amazon Bedrock. She has the app open and doesn't know where to begin.

In the Design and Slides beta on Claude Desktop with a third-party provider, announced November 19, 2026, she can start in two ways. One is to open the Artifacts page. The other is to type a command:

```
/design
```

```
/slides
```

The first command starts a design, such as a wireframe, and the second starts a slide deck, which is what she wants for her training session. Neither step is always required, because Claude can also choose either type on its own. Whichever way the deck begins, she can edit the result directly in the artifact.